A security-minded researcher plans to launch a sandboxed process and immediately send it a rule that hides a folder, counting on the rule arriving before the process begins.

That is a race in Anthropic's Sandbox Runtime (srt). It starts reading `--control-fd`, the descriptor for live config updates, only once the sandbox is up. An update written earlier waits in the channel, so it is not lost and cannot be overwritten by the config the sandbox starts with.

Such a line may be read while the command is still being wrapped, and it then becomes the config the command is wrapped with, filesystem rules included. Whether it is read that early depends on how long the wrap takes; on Linux, a deny glob over a large tree is long enough. Read later, its filesystem rules change nothing. A rule the command must start under belongs in the settings file.